**Worked example: a study path from tools to agents**

Priya, a developer, wants to learn how Claude works with tools and how agents are structured. She picks four modules from "Building with the Claude API", a course on Claude Academy, and keeps them in course order.

1. **Tool use with Claude.** She begins with tool functions and tool schemas, then handling message blocks and sending tool results. Multi-turn conversations with tools, using multiple tools and fine-grained tool calling follow. The final two lessons treat the text edit tool and the web search tool.

2. **Model Context Protocol.** In the module on MCP (Model Context Protocol) she studies MCP clients, defines tools with MCP, and reaches the lessons on the server inspector and implementing a client. The module then pairs two more topics: resources are defined and then accessed, and prompts are defined and then used in the client.

3. **Anthropic apps - Claude Code and computer use.** This module has four lessons: "Anthropic apps", "Claude Code setup", "Claude Code in action" and "Enhancements with MCP servers". It sits directly after the MCP module, so Priya reaches that last lesson with the MCP material already behind her.

4. **Agents and workflows.** Three workflow lessons come early: parallelization, chaining and routing. She then takes agents and tools, environment inspection, and the comparison of workflows versus agents.

Steps 1, 2 and 4 each end with a quiz. Step 3 has none listed.